Both Claude Fable 5 and Claude Mythos 5 were available again on the Claude Platform as of July 1, 2026, when Anthropic restored access to them. Their model IDs are `claude-fable-5` and `claude-mythos-5`. Anthropic referred readers who wanted more information to its statement at https://www.anthropic.com/news/redeploying-fable-5.